Opening or downloading a Smart Report on Claude usage in its default form, where no organization member is identified, produces an entry in the Compliance API feed at `GET /v1/compliance/activities`. The entry holds the `report_id` and may hold `admission_arm`: `"share_recipient"` for someone the report was shared with, `"delegate"` for a member with a limited reporting scope, `"admin"`, or `"unspecified"`. Its type is `claude_insights_report_viewed`. Access to the rendering that attributes findings to individual members is not covered by this type and is logged as a different activity.